**Q: Can someone show a working TypeScript example of an MCP App button that messages Claude, error handling included?**

This script runs in a view, one rendered instance of your MCP App's UI in Claude. Add `<button id="plan">` and an element with `id="status"` to the view's HTML first.

```ts
import { App } from "@modelcontextprotocol/ext-apps";

const app = new App({ name: "Shopping list", version: "1.0.0" });
await app.connect();

const button = document.querySelector("#plan");
const status = document.querySelector("#status");

button?.addEventListener("click", async () => {
  let message = "Continue in the conversation.";
  try {
    const { isError } = await app.sendMessage({
      role: "user",
      content: [
        { type: "text", text: "Plan three dinners from this shopping list: milk, eggs, rice, and spinach." }
      ]
    });
    if (isError) {
      message = "Claude didn't take the request.";
    }
  } catch {
    message = "The request couldn't be confirmed.";
  }
  if (status) {
    status.textContent = message;
  }
});
```

The handler shows a separate status for each of three outcomes: no error, `isError`, and a caught rejection. The no-error status doesn't claim that Claude read the message, and the rejection status doesn't claim that it went unsent.